**Reading a key's state and dates from the Admin API**

Code that parses a retrieved Claude API key meets timestamps shaped like `2024-10-30T23:58:27.427722Z`, with six fractional digits and a trailing `Z`. Anthropic's example uses that form for both `created_at` and `expires_at`. The same example labels the key `"Developer Key"` in `name`, marks it `"active"` in `status` and gives `"user"` as its `key_type`. All five fields appear in the example response of Retrieve API Key, an Admin API endpoint that requires an Admin API key.